Developers calling the Messages API on the `bedrock-runtime` endpoint of Amazon Bedrock can show progress lines during reasoning with these Claude models: Opus 4.7, 4.8, 5, 5.5 and 5.6; Sonnet 5, 5.5 and 5.6; Haiku 5.5; Fable 5, 5.1 and 5.2; and Mythos 5.1 and 5.2. None of them carries the caveat attached to Claude 4.6 and earlier models, which might answer the beta header with a 400 error. The feature is thinking titles, a beta requested with the header `thinking-display-titles-2026-12-01`.